**WebSearch tool on Amazon Bedrock**

WebSearch, Claude Code's web search tool, is not available on Amazon Bedrock. The limitation holds whenever Claude Code is set up to use Amazon Bedrock, for example through the environment variable `CLAUDE_CODE_USE_BEDROCK=1` or the `/setup-bedrock` wizard. A workflow that depends on WebSearch can't call that tool in a Bedrock session.